Prompt efficiency assesses how well Claude routes support tickets when it is given minimal context. The criterion applies in situations where minimizing token count is crucial. To measure it, vary the amount of context provided and record routing accuracy at each level. The goal is at least 90 percent accuracy when Claude receives just the ticket title and a brief description.